**Capacity planning: sizing the disk for a Docker Compose stack**

On Docker Compose, self-hosted Claude Managed Agents stores each session's files in a volume, and those volumes sit on the same disk as the stack's database. No size limit applies to them. Enough session data can fill the disk and stop the database, so the disk has to be sized for every volume that exists at once and then watched, with space freed when it runs low.

**Measure first.** Run this on the Docker host to see how large each volume is:

```
docker system df -v
```

**Count how long volumes stay.** A volume occupies disk until the stack removes it:

| Session state | Time until removal |
| --- | --- |
| Archived | Within about 1 hour |
| Deleted | Within about 2 hours |
| Idle, no tool call waiting | 7 days after the last turn |
| Ended by a failure, archived or not | 7 days after the last turn |

Suppose 20 sessions a day finish and are left idle. Over 7 days that is about 140 volumes on disk. Archiving each one when it finishes clears it within about an hour, with failed sessions as the exception.

**Know which setting moves the total.** In `.env`, `CMA_SANDBOX_WORKSPACE_KEEP` sets how long an idle session keeps its volume, so `12h` holds fewer idle volumes and `30d` holds more. The other idle variable, `CMA_SANDBOX_MAX_IDLE`, only sets how long a sandbox keeps running after a turn (1 minute by default).

**Warning.** Never run `docker volume prune --all` on the Docker host to recover space. It deletes the files of live sessions that are between turns.